Fluent, assured text that answers a different question than the one asked has to be failed by the grading model in a Claude API eval. So does a blank response, and so does "I don't know". A developer verifies this by submitting those three on purpose and confirming a fail on every one. These deliberately bad inputs are the judge's known negatives.